**Confirming that an MCP App opens in the side panel by itself**

Begin a new conversation in Claude and ask Claude to open the MCP App. Two signs show success: the app's rendered UI (its view) appears in the side panel without a click, and the view's `displayMode` reads `fullscreen`. Some organizations and conversations have no side panel, so the check needs one that does. Passing it verifies the server's `preferredDisplayMode` setting of `fullscreen` in `_meta.ui`.